Building a form from a description is the first capability that one Claude marketplace listing claims: the user says what form is needed, and it is built instantly. The same listing names three tasks that follow as responses come in, which are querying submissions, pulling files and documents, and making entry changes. These claims belong to the listing for the Cognito Forms plugin.